**Q: Base URL for Zoom Contact Center calls? And where's the spec?**

A: The Contact Center reference in the Zoom plugin for Claude, found in Anthropic's knowledge-work-plugins repository, gives `https://api.zoom.us/v2` as the base URL. Endpoint paths are appended to it, so listing address books looks like this:

```
GET https://api.zoom.us/v2/contact_center/address_books
```

For the specification, the reference names this OpenAPI JSON as its canonical source: https://developers.zoom.us/api-hub/contact-center/methods/endpoints.json. The methods and paths in the plugin's endpoint tables are generated from the `paths` object of that official Zoom API Hub document. Authentication details are kept in a separate file, `authentication.md`, next to the reference.